Ngozi, a release engineer, wants the first step of a deployment to record exactly which branch and commit are going out, so that later steps can consult the record.

An initialization slash command in the state-carrying example of `advanced-workflows.md` (command-development skill, plugin-dev plugin for Claude Code) does that. It allows Write and git commands, and it reads the branch and latest commit inline:

```markdown
---
description: Initialize deployment workflow
allowed-tools: Write, Bash(git:*)
---

Current branch: !`git branch --show-current`
Latest commit: !`git log -1 --format=%H`
```

State is saved to `.claude/deployment-state.local.md`, whose YAML frontmatter holds five fields:

```markdown
---
initialized: true
branch: $(git branch --show-current)
commit: $(git log -1 --format=%H)
timestamp: $(date -u +%Y-%m-%dT%H:%M:%SZ)
status: initialized
---
```

Below the frontmatter, the file lists the next steps. The command finishes by telling Ngozi to run `/deploy-test` to continue.